While refactoring a shipping app, Kenji asks Claude Code to hand a task to his other session, named `api-worker`, on the same machine. The handoff fails, and the sending session's tool result reads:

```text
Failed to send to api-worker: Refusing to send: reply target is a symlink
```

He worries that half a message went somewhere unexpected. Nothing was sent. Before writing a cross-session message (one addressed to another of your sessions), Claude Code verifies that the target session's inbox socket is the endpoint the message was addressed to. If a check fails, the send is refused in the sending session and the target receives nothing. The words after `Refusing to send:` say which check failed.

Usually Kenji needs to do nothing, because the check exists to stop a message from reaching any endpoint other than the addressed session. A symlink refusal that repeats for one session is worth investigating at that session's socket path.